**Q: Has Anthropic's Claude Code team written anything that explains "loop engineering"? I keep seeing the phrase and want a starting point.**

Yes. The article is "Loop engineering: Getting started with loops," written by Delba de Oliveira and Michael Segner and published on June 30, 2026. It set out how the Claude Code team defines an agentic loop, meaning an agent that repeats cycles of work until a stop condition is met. It then covered four types and when to use each: turn-based, goal-based, time-based and proactive loops. The authors noted that people were talking about "designing loops" instead of prompting a coding agent, and that searching X for a definition turned up multiple different answers.